# Worked example: a photo renamer installed as a Windows app

Dana has a Pro plan and Claude for Windows version 6.28899.0, the minimum for Install as app, the beta feature that installs an artifact as a desktop app. She writes in a chat: "Make a Windows app that renames the photos in a folder by date." Claude makes an artifact, and she installs it. Building it counts toward her plan's usage limits, and so would any requests the app later makes to Claude.

She can launch it from the Claude Apps folder in the Start menu or from the desktop shortcut. In Claude Desktop she can select "Open installed app" on the artifact, or open the menu button (☰), go to File > Apps, select the app, and select "Open." In every case she has to be online and signed in to Claude Desktop.

Changing files falls under "Full access to this computer," so the app asks for it. That permission reaches well beyond one folder: the app can run any program and read, change, or delete her files without asking each time, and it gains the other permissions too unless she turned them off. Anthropic doesn't review apps before installation, so the test is whether she trusts everyone who wrote it. No other user has edited it, and she selects "Allow."

Later she edits the artifact to change the date format. No reinstall is needed, because the app is the same artifact in its own window and changes along with it. Claude asks for permission again, since an "Allow" covers a single version and her own edits count as an update. Had she chosen "Don't allow," that answer would have stayed until she changed it. If the app loaded code from another site, that code could change without a new request.